Rori, the Claude-supported math tutor from Rising Academies, was examined in school-based studies by researchers from the University of Oxford and JPAL. Those studies found a 0.3 standard deviation effect size in math learning, a measure that expresses the learning gain in units of standard deviation. Anthropic's customer case study on Rising Academies describes the result as equivalent to accelerating a year's worth of learning.